**I see the same error twice for one failed workflow: once on its own, once in the result. Which one counts as the failure?**

The run ends at the second one. In Claude Managed Agents (beta), a workflow run that ends in `error` first sends `workflow_run.error`, then sends `workflow_run.status_ended` with the same error in its `result`. The first event is a report: it describes either an error of a run or a start that the server refused. Its `error` has a `type` and a `message`, and the message is safe to log.

Log `workflow_run.error`, but don't close the run on it. If its `workflow_run_id` is `null`, no run started. If it has an ID, keep tracking that run until `workflow_run.status_ended` arrives.